# Refactoring a brittle deny rule for Inference hooks (Python)

In Inference hooks, available to Claude Enterprise organizations, an AI security server gives a verdict on each tool call frame, the request listing Claude's tool calls as `tool_use` blocks. The rule below is meant to stop calls that carry a marker string.

**Before**

```python
def denied(block):
    return (
        block["tool_name"] == "crm_search"
        and block["tool_info"].get("toolset_name") == "crm"
        and MARKER in block["input"]["query"]
    )
```

All three conditions must hold, so the call passes as soon as one value differs or is missing. `toolset_name` names the tool's server or group, yet it is not a stable identifier. The `query` key is fragile too: the protocol fixes which fields exist, while a tool's `tool_name`, `input` fields and `tool_info` values can vary by Claude product and by conversation, and can shift over time.

**After**

```python
def strings(value):
    if isinstance(value, str):
        yield value
    elif isinstance(value, dict):
        for key, item in value.items():
            yield key
            yield from strings(item)
    elif isinstance(value, list):
        for item in value:
            yield from strings(item)


def denied(block):
    if any(MARKER in s for s in strings(block["input"])):
        return True
    if block["tool_info"].get("tool_type") == "web_search_20250305":
        return True
    return DENY_UNMATCHED
```

Each check now denies independently. The first walks the entire `input`, whatever the tool is called. The second, added for an organization that blocks this tool, compares `tool_type` as an exact string. That field is the versioned type of an Anthropic-defined tool, present on every platform tool and some client tools, and no name or date should be parsed from it. `DENY_UNMATCHED` is a deliberate setting, because tool names the server has never seen will arrive.

The rewrite adds no exemption by `tool_info.type`. That object tells you who runs or provides a tool, and leaves open what the tool can reach.